A court interpreter recently changed her name. She types her new email address into Claude for Government, signs in at the agency's identity provider, and lands on a page headed **Signed in with a different account**.

This page appears when the identity provider returns an address other than the one the person typed. She doesn't have to stop there, because she can continue as the returned address.

If sign-in then finds no organization for her, a tenant administrator has two ways to fix it. One is to verify the returned address's domain under **Domains** on the Identity and access page, since Claude for Government routes people to a tenant by the domain of their email address. The other is to correct the address that the identity provider sends for her.